For SEO research in Ahrefs that spans Site Explorer, Keywords Explorer, Site Audit and Rank Tracker, along with backlink analysis, content gaps and reporting, the Claude marketplace on claude.com lists a plugin made up of twelve Agent Skills. Every one of the twelve is described as read-only. The plugin's name is Ahrefs Skills - Automations.app.